On Tuesday an eval case passes; on Wednesday, with nothing edited, it fails. The case covers a Claude-driven agent that drafts a neighborhood newsletter, and the grader compares event dates in the draft with the computer's current date.

That grader is measuring the environment, not the agent. The `/claude-api hillclimb` workflow for improving an app against a fixed eval has developers spot-check the graders that their gates depend on before round 1. A grader passes on two conditions. It must read the artifact the agent actually writes, which here is the newsletter draft the agent produces. And nothing outside the fixture (the case's own test setup) may flip its verdict. Outside influences to look for include host repo state, pre-seeded files and the wall clock. The newsletter grader fails on the wall clock; an old draft already sitting in the folder would be the pre-seeded-file version of the same fault.